Halfway through a long coding session in the Code tab, a game developer's Claude Desktop app stops unexpectedly. The next day her studio's administrator checks the **Desktop usage** page for their third-party (Desktop 3P) deployment, and her totals look a little lower than she expected.

That is consistent with how the page works. Its counts are approximate, and an app that stops unexpectedly can lose its last few minutes of counts. Claude Desktop sends counts to Anthropic every few minutes during use and when it quits, so an abrupt stop can come before the latest batch goes out. The administrator should read sessions and tokens on this page as close estimates of activity and not as an exact ledger.